The Workato plugin for Claude has four capabilities named together in its Claude marketplace listing. According to that listing, users can execute enterprise automation recipes, manage integrations between business applications, monitor workflow performance, and create complex data transformations. All four are carried out through Workato's enterprise automation platform.